**`auth:` and `assume_role` for multiple AWS accounts**

`auth: {}` on an Amazon Bedrock upstream in the Claude apps gateway selects the default credential chain, which uses the pod's identity. Each AWS account gets its own upstream. For a second account, add `assume_role` to get short-lived credentials, or set explicit credentials or a bearer token in `auth:`.

```yaml
upstreams:
  - name: bedrock-main
    provider: bedrock
    region: us-east-1
    auth: {}
  - name: bedrock-acct2
    provider: bedrock
    region: us-east-1
    auth: {}
    assume_role:
      role_arn: arn:aws:iam::222222222222:role/claude-gateway-bedrock
```